**I'm new to this. Which fields in the Messages usage report tell me how many tokens we used, and can I see web searches too?**

Each item in a time bucket's `results` array from Get Messages Usage Report (`GET /v1/organizations/usage_report/messages`) splits token usage across four fields:

- `uncached_input_tokens` counts uncached input tokens processed.
- `cache_read_input_tokens` counts input tokens read from the cache.
- `cache_creation` is an object holding the input tokens for cache creation.
- `output_tokens` counts the tokens generated.

Web searches are there as well. The `server_tool_use` object covers server-side tool usage, and its `web_search_requests` field gives the number of web search requests made. Anthropic's example shows 1500 uncached input tokens, 200 cache-read tokens, 500 output tokens and 10 searches. This is a legacy Usage and Cost API endpoint; new integrations should use `GET /v1/organizations/analytics/usage` in the Usage and Cost Analytics API.